`baton-plan` is the skill in the Baton plugin for starting a large or multi-direction task in Claude Code. It tells Claude to set the goal first and then run up to two parallel research rounds from several angles. In building the plan, Claude is told to keep facts that have sources apart from questions that are still open.